Lucia builds the attendee portal for a ticketed online festival run on Zoom Events. She knows the identifiers of the event and of the particular session, and she needs to fetch what a ticket uses to join that session.

The matching Zoom Events endpoint is "Get ticket session join token by Event ID and Session ID". The granular OAuth scopes reference in the Zoom plugin of Anthropic's knowledge-work-plugins repository, which lists the permission string for each endpoint, places it in the Sessions group with these two scopes:

```
zoom_events:read:session_token
zoom_events:read:session_token:admin
```

Lucia uses `zoom_events:read:session_token` or its `:admin` form. This is a different scope from `zoom_events:read:session`, which the reference assigns to the endpoint that gets session information.